An accounting practice wants its whole catalog of engagement codes available as labels for claude.ai projects before the busy season. The developer has sketched a loop with a progress bar, but there is a shorter route.

The labels are project tags, and each code is a value on the list kept by a tag key, the category being reported on. Through the Admin API for project tags (in beta for eligible Claude Enterprise organizations), every request adds just one value. For a large batch, an organization owner can import a CSV file from the tags page in claude.ai at `https://claude.ai/admin-settings/tags`. The developer prepares the file and hands it to an owner.

The file deserves a read-through first, because everyone in the organization can see tag key names and values, and nothing sensitive belongs in them. Codes created later can be added one at a time through the API.